A freelance developer is writing instructions for an automated reviewer and is stuck on the opening move. The reviewer will be handed only a pull request number, so it has to fetch what the change is and which lines it touches.

The `review-pr-ci` command in the anthropics/claude-cookbooks repository handles this in its first step, titled "Gather PR context". It tells Claude to get the pull request's details and diff by running two commands:

```
gh pr view $ARGUMENTS
gh pr diff $ARGUMENTS
```

Here `$ARGUMENTS` is the number of the pull request to review. The first command supplies the details and the second supplies the diff. This comes first because step two passes the diff and changed files to a code-reviewer agent for analysis. Both commands appear in the file's `allowed-tools` list, as `Bash(gh pr view:*)` and `Bash(gh pr diff:*)`.